Reaching into a private SDK module for a type creates work at a major-version upgrade. For the `anthropic` Python SDK going from 0.x to 1.x, the module to search for is `anthropic._types`:

```bash
rg -n -F "anthropic._types" src/
```

Two names imported from there are among the exports that 1.x renamed or removed: `ProxiesDict` and `AsyncTransport`. Any import of them from that module belongs on the upgrade checklist.